**Questions and answers on the Claude changelog entry about zero data retention with Enterprise Frontier Safeguards**

*What did the entry announce?*
Its headline reads "Offer zero data retention with Enterprise Frontier Safeguards to your eligible customers." The news was that companies building products on Claude could begin offering zero data retention (ZDR) with Enterprise Frontier Safeguards (EFS) to those of their customers who are eligible.

*When was it published, and at what release stage?*
The entry is dated December 17, 2026. Anthropic made the offering available that day in beta, and the entry itself is tagged Beta.

*How is the entry categorized in the Claude changelog?*
The department field says Security, and the account type field says API.

*Who was the announcement addressed to?*
It spoke to the companies that build on Claude. They are the ones who offer ZDR with EFS, and their eligible customers are the ones who receive it.

*How would a company learn that it could take part?*
By notification. Anthropic wrote that "Companies eligible to offer EFS ZDR will be notified with instructions on how to get started." EFS ZDR is the short form that it used for the combined offering.

*Where were companies sent for setup guidance?*
Anthropic pointed them to the developer docs, which it named as the place to learn how to set up EFS ZDR.